**Q: I assumed plugin skills in Claude Cowork are fixed, take it or leave it. The /tech-debt output is close but not how we run retros. Am I stuck with it?**

No, a plugin skill in Claude Cowork is a starting point. You can customize `/tech-debt`, the Engineering plugin skill that drafts the sprint retro, with your own practices and expertise. Alternatively, you can save the work you've done as a skill of your own. Either route starts with a request in the task, such as:

```
Make what we've done in this task so far into a skill, or edit the /tech-debt skill with my feedback.
```

After a few minutes of conversation, the skill runs with your standards from then on.